Suppose an executor model on the Claude Messages API consults its advisor model twice through the beta advisor tool, and your application then sends a request whose final message consists solely of `tool_result` blocks. The count does not reset: both calls are still tallied, because that request belongs to the same turn. A request resuming after `pause_turn` without a resumption token is treated the same way. The tally is checked against `max_uses`, so with `max_uses` set to 3, one advisor call remains.